Anthropic's webinar "Claude Code for Healthcare: How Physicians Build with AI" includes live demos of physician-built solutions, showing what practitioners made with Claude Code and the clinical and administrative problems they are solving. It also discusses safety and verification in clinical contexts, specifically how physicians approach auditability, compliance and output traceability when building with Claude Code.